**Logging the `request-id` header from Java**

Writing the `request-id` header of each Claude API call to a log means the value is on hand later, when a request is reported to Anthropic and the ID should accompany the report. The Anthropic Java SDK makes this header available on raw responses, so the call is made through `client.messages().withRawResponse()` and yields an `HttpResponseFor<Message>` (package `com.anthropic.core.http`). The value arrives wrapped in an `Optional<String>`, returned by `requestId()`.

```java
HttpResponseFor<Message> raw = client.messages().withRawResponse().create(params);

raw.requestId().ifPresent(id -> System.out.println("request-id: " + id));
```